**What "chat and coding session data" includes**

Chat and coding session data is the material from consumer Claude accounts (Free, Pro, Max, and Claude Code on those plans) that Anthropic may use to improve its models when one of its conditions for use is met. The term covers the entire related conversation, along with any content, custom styles or conversation preferences. Data collected when using Claude for Chrome also counts. Raw content from connectors such as Google Drive is excluded, though it may be included when copied directly into the conversation.